# How to prepare a machine for Claude Code: credentials, launch folder and WebDAV

**Step 1: Know where your credentials are kept.** Claude Code stores API keys and tokens differently on each operating system:

- On macOS, they go in the Keychain when it is available.
- On Linux, they go in a file with mode `0600`.
- On Windows, they go in a file that inherits the access controls of your user profile directory.

For Windows users, this means the profile directory's access controls are the ones that protect the credential file.

**Step 2: On Windows, leave WebDAV disabled.** Anthropic recommends that you neither enable WebDAV nor let Claude Code access paths such as `\\*`, which may contain WebDAV subdirectories. With WebDAV enabled, Claude Code may be able to trigger network requests to remote hosts in a way that bypasses the permission system, the mechanism that decides which actions need approval. Microsoft has deprecated WebDAV because of security risks. If Claude Code asks for access to a path of that form, decline it.

**Step 3: Launch from a project folder.** An interactive session shows the workspace trust dialog when it starts in a folder you haven't trusted. From a project subdirectory, your acceptance is saved for that directory. Starting directly in your home directory behaves differently: acceptance lasts for the current session, nothing is written to disk, and the dialog comes back at the next launch. There is no setting that makes home-directory trust persist, so the fix is to change where you start Claude Code.